# Settings that an administrator's policy outranks in Claude Code 2.1.282

Claude Code, Anthropic's agentic coding tool, reads configuration from more than one place, including a project's settings, local settings and the managed settings that carry an administrator's policy. Version 2.1.282 narrowed what some of these places can decide.

**Telemetry.** From 2.1.282, project and local settings ignore OpenTelemetry variables that turn on export, set the export endpoint or capture content. `CLAUDE_CODE_ENABLE_TELEMETRY` and the `OTEL_LOG_*` variables are examples. The release also made this visible: a startup notice, a `/status` entry and a `claude doctor` entry list the telemetry variables in a project's settings files that were ignored or that turned telemetry off.

**Sandbox exclusions.** Entries for `sandbox.excludedCommands` that come from project or local settings are ignored under either of two conditions. The first is that managed settings or `--settings` set `allowUnsandboxedCommands: false`. The second is that managed settings set `allowManagedDomainsOnly: true`.

**Broken policies on Windows and WSL.** An admin policy can be present yet invalid or unreadable, whether it sits in HKLM or in `managed-settings.json`. Version 2.1.282 changed this case so that such a policy keeps the user-writable HKCU settings and the WSL `/etc/claude-code` settings from applying.

**Auto mode with telemetry off.** A related change affects auto mode, one of Claude Code's permission modes, which relies on a classifier. On a direct Anthropic API connection with telemetry off, 2.1.282 made auto mode use the server-side classifier by default. Setting `CLAUDE_CODE_AUTO_MODE_SERVER=0` opts out of that default.